**Any real numbers on what moving a manual behind a tool saves?**

Yes. The Claude Cookbook's cost optimization guide, published August 9, 2026, measured this on an insurance claims agent built on the Claude API with Opus as its default model. The starting prefix (the system prompt with the full underwriting manual of about 11K tokens, a prose recap of the tools, twelve tool schemas and a claim message) counted 13,462 tokens. After the manual moved to a `read_manual` lookup tool and the system prompt was rewritten in a lean form, the count was 2,517 tokens, a saving of 10,945.

That figure measures prefix size only. The manual then cost a tool turn whenever a claim required it, so cost per task has to be checked separately.